Hard deletion of agents does not exist on Claude Platform on AWS; an agent can only be archived. An administrator who denies `aws-external-anthropic:Delete*` in the hope of protecting agents has therefore left the archive operation open. To close all write routes under `/v1/agents`, the IAM policy has to deny the creation action `CreateAgent`, the update action `UpdateAgent`, and the action behind archiving, `ArchiveAgent`.